An on-call runbook for a coworking space's booking assistant has one line for Claude API failures: "try a new key." The developer wants steps that match the actual problem, and three statuses divide it up.

- **401 `authentication_error`:** the credential is at fault, for example an API key that is malformed, revoked or expired. One exception is a 401 beginning `CORS requests are not allowed for this Organization`, which is not a credential problem.
- **402 `billing_error`:** something is wrong with billing or payment information. Check the payment details in the Claude Console at https://platform.claude.com, or in AWS Marketplace on Claude Platform on AWS.
- **403 `permission_error`:** the API key isn't permitted to use the specified resource. Check the organization's access and workspace settings in the Claude Console.

The runbook's old advice fits the 401 case, while a 402 or 403 sends the responder to the Claude Console.